A developer who has just joined a plant's operations team opens the morning dashboard and wants to know which piece of the system writes the daily history, and which pieces depend on it, before she changes anything.

The answer is the pulse day record, a handoff contract in the claude-for-manufacturing plugin of the GitHub repository anthropics/claude-plugins-official. A handoff contract defines the shape that one skill emits and another consumes. This one is contract version 1, defined in `shared/contracts/pulse-day-record.md`, and it belongs to chain 3, the morning plant pulse.

Step 3 of the `morning-plant-pulse` skill emits the record. The Operations Command Center dashboard consumes it in two places: the trend panel and the week-over-week movers. The next pulse run also reads it back. Before she alters a field, she therefore has one producer and those readers to check.